**What the sandbox's background programs can see**

While listing processes on her Linux workstation, a systems engineer named Noor noticed extra programs that Claude Code's sandbox had launched, including a network bridge. She was curious whether they inherited the credentials Claude Code itself uses, and thought about wrapping them in a script to clear variables.

Claude Code 2.1.325 (November 13, 2026) made two relevant changes. First, the programs that the sandbox starts for its own use, such as its network bridge, were changed to run without Claude Code's sign-in tokens and API keys in their environment. Second, ripgrep, local git commands and the sandbox runtime's own helper programs were changed to run without the mTLS client key's passphrase in their environment. Updating to 2.1.325 or later gives Noor both behaviors.